One request taken from a sophisticated attack might look harmless on its own, Anthropic notes, because such attacks are generally spread over multiple queries. This matters for customers on Anthropic's legacy zero data retention (ZDR) arrangement, whose protection works at the level of the individual request. Each request is checked in real time for whether it might cause harm, and the safeguards that perform this check are Claude's classifiers.